# Three misconceptions about multiagent sessions in Claude Managed Agents

Developers arriving from other orchestration code often carry assumptions that do not hold in Claude Managed Agents (beta, header `managed-agents-2026-04-01`). In a multiagent session, one *coordinator* agent delegates work to *subagents*, and each agent runs in its own *thread*, an event stream with isolated context.

**"Subagents are tools, so they go in `tools[]`."** They do not. The roster, meaning the agents declared for the coordinator to delegate to, belongs in `multiagent`, a top-level field of the agent. It is also not an argument to `sessions.create()`. The coordinator receives its delegation tools automatically and decides when to use them, so there is no delegation entry to add by hand.

**"A subagent can hand part of its job to its own subagents."** Delegation stops after one level. The session's coordinator is the only agent that delegates, and a configuration with depth greater than 1 is a validation error. A plan in which a research lead manages its own team of readers under a top-level coordinator has to be reshaped so that the coordinator calls the readers directly.

**"Everyone in the session knows what the user said."** Threads share the container and the filesystem, but conversation history and tools are separate. A subagent cannot read the exchange between the user and the coordinator, and it works with the tools from its own agent configuration, not the coordinator's. If the coordinator has a search tool and the subagent's configuration lacks one, delegation does not lend it. A subagent does retain its own earlier turns, because threads persist and the coordinator can send it follow-ups.